A dedicated cloud account is Anthropic's recommended home for the bucket used in customer-owned storage, a feature of the Enterprise Frontier Safeguards (EFS) beta. The recommended account holds only this bucket, and no other Anthropic organization has used it for customer-owned storage. This is a recommendation for the Amazon S3 setup, and an account that holds other buckets can also be used.